A chief operating officer ranked her company's automation ideas in January. By spring the business has new problems, and the list looks stale. How often should it be revisited, and against what?

Impel, which builds vertical AI for automotive dealers and OEMs, does it monthly. According to Anthropic's customer story, Impel's leadership re-scores its portfolio of Claude agent opportunities each month against whatever new problems the company is seeing.

The portfolio began with close to 100 agent candidates, culled to less than 40. Each candidate mapped to one of six root-cause clusters, such as revenue leak & retention risk. Each cluster was scored on impact and build complexity and placed in a bucket labeled fund-now, back-half, or next-year. The team is aiming for an agent for every job, department, role, and process, which is a goal Impel is working toward.